**Q: Bug report for the Bedrock edition of Anthropic's Prompt Engineering Interactive Tutorial: what goes in it?**

As much information as you can give. The contributing guidelines for the tutorial's Amazon Bedrock edition, in the anthropics/courses GitHub repository, call four kinds of detail "incredibly useful":

- a reproducible test case or series of steps
- the version of the project's code that you are using
- any modifications you have made that are relevant to the bug
- anything unusual about your environment or deployment

Say you edited an exercise before it started failing. That edit is a modification relevant to the bug, so describe it in the report alongside the steps that trigger the failure.